After switching on an optional add-on in her Model Context Protocol (MCP) client for a bike-rental service, Sofia finds that the server behaves as if nothing had been announced. The connection uses protocol version `2025-11-25`.

The add-on is an MCP extension, and on `2025-11-25` or earlier two checks apply. First, Sofia should confirm that her SDK can send and receive the `capabilities.extensions` field, which travels as `params.capabilities.extensions` in the `initialize` request and `result.capabilities.extensions` in the response. The field is not part of the published schemas for these versions and is not required for conformance, so an SDK may not carry it. Second, she should confirm that the extension itself supports the negotiated protocol version, meaning the one that client and server agreed on. If the server's capabilities omit `extensions` or this particular extension, she treats it as unsupported.